Token-to-word conversion for Claude context windows depends on the tokenizer, the component that turns text into tokens. On the current tokenizer, which arrived with Claude Opus 4.7, 1M tokens (the size of Claude Fable 5.1's context window) holds roughly 555k words or 2.5M Unicode characters. Models that predate Claude Opus 4.7 fit about 750k words into 1M tokens. For a smaller size, 200k tokens is roughly 150k words. All of these numbers are approximations for sizing input.